**If `/claude-api hillclimb` creates the `v1/` folder instead of me, do the same file rules apply? And will the report builder complain if something is left out?**

The rules are the same whoever adds the directory, and the builder won't complain. Once a Claude eval has a `v1/` next to `baseline`, the non-baseline files come into play: `change.md` for the rationale, `change.patch` for the diff, and a `<name>.before.<ext>` plus `<name>.<ext>` snapshot pair for each edited file.

Their absence is a silent failure. The report gets built without an error, but its Harness Changes panel, which shows what was edited and why, comes out empty. Open that panel after adding a variant to confirm that the files were written.